**Requests five, six and seven need the carried-over value too**

Say a loop's history is summarized by client code just before request four. That request includes the leftover budget, and so must requests five, six, seven and all that follow, with the same number until the history is replaced again. The number travels as `remaining` inside `task_budget`, the Claude API's beta token allowance for agentic loops (header `task-budgets-2026-03-13`):

```python
output_config = {
    "task_budget": {
        "type": "tokens",
        "total": 128000,
        "remaining": 83000,
    },
}
```